**Q: A customer approved our brand-new Linked billing app, yet the final step returns `unauthorized_client`. We bill only with the operator's credential, so what could be missing?**

Check whether the app has a default workspace. It's the workspace in your organization where requests with customers' own access tokens run, so it can look optional in your setup. It isn't: every new Linked billing app (beta on Claude Platform) needs one, even when it never uses those tokens.

Linking ends with your back end exchanging a one-time code for a connection to the customer's organization. With no default workspace, that exchange fails with `unauthorized_client`. Set one on the app's **Client authentication** tab in the Claude Console, where the setting appears once an operator service account is saved.